**Getting hooks registered ahead of start-up work**

Start-up work that runs before an app's hooks are registered became less likely, though not impossible, in version 0.3.321 of the Claude Agent SDK for TypeScript. The release did this by having `initialize` read while the process boots. The improvement is specific to the Claude Code binary bundled with the SDK, and it applies to `resume` and `continue`.